A cursor-driven incremental read of the Compliance API Activity Feed on Claude Platform carries a cursor from one response to the next request. Prefer it to window polling, which queries time ranges periodically, when three things are true: you want the lowest latency from an activity occurring to your pipeline ingesting it, you want to skip pages already drained, and you have a durable place to keep the cursor between runs.